An infrastructure engineer at a legal research company has created an encryption key in Azure Key Vault and wants Anthropic to use that one key, while the vault's other keys stay out of reach. For customer-managed encryption keys (CMEK) on Claude Platform or Claude Enterprise, she assigns the role "Key Vault Crypto Service Encryption User" to Anthropic's service principal, the identity of Anthropic's application in her Entra tenant. The scope is the key itself, not the vault. With the Azure CLI:

```bash
VAULT_ID=$(az keyvault show --name <your-vault-name> --query id -o tsv)

az role assignment create \
  --role "Key Vault Crypto Service Encryption User" \
  --assignee-object-id <sp-object-id> \
  --assignee-principal-type ServicePrincipal \
  --scope "${VAULT_ID}/keys/<your-key-name>"
```

The first line looks up the vault's `id`, and the `/keys/<your-key-name>` suffix narrows the scope to one key. `<sp-object-id>` is the service principal's `id`. The role lets the application read the key's metadata and use the key to wrap and unwrap other keys.